A baseline and a threshold are two elements of an effective cloud cost anomaly prompt in Claude Cowork. The baseline is what this month's costs are compared with. Three months serves as a baseline, while one month is noise. The threshold is the cutoff for flagging a line, such as "more than 20% over," and it reduces a wall of numbers to a short list worth reading.